Signing in to Claude in Microsoft Foundry with Microsoft Entra ID calls for one more install beyond the Anthropic SDK in Python, TypeScript, Go, Java and Rust. The dependency's name varies. Go fetches `github.com/Azure/azure-sdk-for-go/sdk/azidentity`, TypeScript installs `@azure/identity`, and Python installs `azure-identity`. Rust runs `cargo add anyhow azure_core azure_identity`. Java takes `com.azure:azure-identity`, using whichever version is latest on Maven Central. In all five languages this extra piece is the Azure Identity library.